**Why am I hitting 429s on environments at such low volume?**

*My setup script fires ten parallel calls to the Claude Managed Agents Environments endpoints. I thought I had hundreds of requests a minute to play with.*

Environments have tighter limits than the other resources. In Claude Managed Agents (beta), all operations on Environments endpoints are limited to 60 requests per minute per organization, with a maximum of 5 concurrent requests. Ten calls in flight at once is over that concurrency maximum even if your per-minute total is small. The larger figures you remember, 300 per minute for creates and 600 for other operations, apply to Agents, Sessions and Vaults. Keep environment calls to 5 at a time and 60 per minute across your organization.